Anthropic's Founder's Playbook says the Launch stage, the phase after a startup's MVP, requires a set of lightweight, repeatable product management processes that can run without founder intervention to trigger or function. It advises using Claude to design them: how the product timeline and work cycles will be structured, what a spec needs to include before Claude Code touches a feature, how bug reports get triaged and routed, and what the weekly metrics report covers and how it's distributed.